**Making a Claude moderation reply ready for `json.loads`**

Python's `json.loads` receives the reply text unmodified in Anthropic's definition-based moderation example for the Claude API:

```python
assessment = json.loads(text_block.text)
```

Here `text_block` is the first text block of the response. Two prompt instructions prepare for this call. "Respond with ONLY a JSON object" introduces a format with `violation`, `categories` and an `explanation` to be included only if there is a violation. "Do not include markdown formatting or code fences in your response." closes the prompt. Both instructions come from the function `moderate_message_with_definitions`.